**Marketplace restrictions that follow Cowork everywhere**

Adding a marketplace from a git repository is checked against the organization's admin console lists no matter where a Cowork session runs, whether locally, inside a full VM sandbox, or on a remote VM. The check is performed by claude.ai, which is why it works even though Claude Code in Cowork never fetches server-managed settings from the admin console. It covers additions made on claude.ai and from Cowork's **Customize** and **Plugins** pages. The two lists involved are `strictKnownMarketplaces` and `blockedMarketplaces`.